Several mock interviews run at once on a career-coaching platform, all through one Anthropic Python client. To tell which Claude request belongs to which interview, the developer has been building a fresh client for every candidate and copying the monitoring settings over each time.

The Anthropic Python SDK's OpenTelemetry tracing accepts a conversation ID for a single call. `client.with_options()` returns a copy of the client, and the `conversation_id` key goes in that copy's `open_telemetry` option:

```python
message = client.with_options(
    open_telemetry={**client.open_telemetry, "conversation_id": "conv_42"}
).messages.create(
    model="claude-opus-5-6",
    max_tokens=1024,
    messages=[{"role": "user", "content": "Ask me the next interview question"}],
)
```

The `**client.open_telemetry` part is required for keeping what was already configured. `with_options()` replaces the whole option, so a dict holding only `conversation_id` would discard the client's other tracing settings for that call. Spreading the existing value first carries them along.